**Q: I'm counting tokens on a message with several PDFs and I get `media_processing_failed`, but it only points at one file. Does that mean the rest are fine?**

Not necessarily. Token counting in the Claude Messages API (`POST /v1/messages/count_tokens`) stops at the first PDF that fails and then lists only that block, so later PDFs may still have problems that haven't been reported yet.

The error itself, `media_processing_failed` with HTTP status 400, means that the content of one or more images or documents is corrupt, is not the kind of file the block takes, or cannot be rendered. Replace or remove each block listed in `paths`, then retry. When counting tokens, another bad PDF could surface on the next attempt.